**Q: What is "per-message effort" in the Claude API, and why would I use it?**

It is a way to change the effort level partway through a conversation by supplying a per-message `output_config`. Effort sets how many tokens Claude spends, and the benefit of the per-message form is that the prompt cache is preserved when the level changes. A coding session could step up a level for a difficult debugging turn and step back down afterward while keeping its cache. Claude Fable 5.2, Claude Mythos 5.2 and Claude Opus 5.6 support it. Availability is limited to supported platforms, so confirm that yours is one of them before you build on it.